**Still on `claude-opus-4-7`. Is thinking a 5-series thing, or do older Opus and Sonnet versions have it?**

Your model has it. Thinking, where Claude reasons through a problem before answering, reaches back into the 4-series on Claude Platform.

The supported Opus models are `claude-opus-5-6`, `claude-opus-5-5`, `claude-opus-5`, `claude-opus-4-8`, `claude-opus-4-7`, `claude-opus-4-6` and `claude-opus-4-5-20251101`.

For Sonnet, the list is `claude-sonnet-5-6`, `claude-sonnet-5-5`, `claude-sonnet-5` and `claude-sonnet-4-6`.

Thinking is on by default in the Messages API, and where it's off by default you enable it by setting the `thinking` parameter.